# Reviewer's questions for a new detekt rule in anthropic-sdk-java

This briefing covers a change that adds a custom rule to `anthropic-java-detekt-rules`, the module of house-style detekt lint rules in the anthropics/anthropic-sdk-java repository.

**Is every part present?** A complete addition has a rule class under `src/main/kotlin/com/anthropic/detekt/`, a registration in `AnthropicRuleSetProvider.kt`, a default entry in `src/main/resources/config/config.yml`, an enabling entry in `config/detekt/detekt.yml`, and a test in `AnthropicRulesTest.kt`. After those five steps the contributor runs `./scripts/detekt-baseline` and commits the updated baselines, the files that hold pre-existing violations.

**Is the test in the right form?** Rule tests live in `AnthropicRulesTest.kt`. Check whether the rule is annotated with `@RequiresTypeResolution`, because such a rule is tested with `compileAndLintWithContext(env, ...)`.

**Do the unit tests pass?** The module's tests run through Gradle:

```bash
./gradlew :anthropic-java-detekt-rules:test
```

**How are deliberate exceptions handled?** Some code departs from a rule on purpose and will continue to do so, for example because of a reflection contract. A permanent, intentional exemption of that kind is written as `@Suppress("RuleId")` at the declaration, with `RuleId` replaced by the rule's identifier. Placing it there keeps the reason beside the code.